`CLAUDE_CODE_MCP_SERVER_NAME` and `CLAUDE_CODE_MCP_SERVER_URL` are environment variables that Claude Code makes available to `headersHelper` scripts for MCP (Model Context Protocol) servers. Both were added in Claude Code 2.1.85 on March 26, 2026. With the server's name and URL in its environment, a single helper script can serve multiple MCP servers.

```bash
echo "$CLAUDE_CODE_MCP_SERVER_NAME"
echo "$CLAUDE_CODE_MCP_SERVER_URL"
```